A job that mirrors plugin archives from a Claude Enterprise organization should skip any version it already saved. Those files are fixed for good, and fetching them again through the Plugins API uses up part of the limit on read requests. The job can instead remember the version IDs it has seen and read the plugin on each run. An unfamiliar ID is the signal to call `GET /v1/organizations/plugins/{plugin_id}/versions` and download what is missing, once per version. The plugin fields to compare are `served_version_id` and `latest_version_id`.